**Having run content teams for years, I want to check something. In the long-term vision AirOps describes, the agent would actually publish pages itself and humans would mostly sign off on strategy?**

Yes, that matches what AirOps CEO Alex Halliday said in Anthropic's case study on the company, with edits as the other human job. His words were: "We're building toward a world where an agent identifies an underperforming page, drafts updated content grounded in brand voice, and publishes it, with a human only needing to confirm strategy and provide edits when needed." The agent would therefore handle three steps: finding the weak page, drafting the update, and publishing it. Halliday framed this as something AirOps was building toward, and he added, "Claude is central to that vision."